**Which key setup should I request ahead of time so our on-call staff can force Claude Enterprise sign-outs starting from just an email address?**

Ask for an Enterprise Admin API key with two scopes. `write:members` allows the beta sign-out request (`POST /v1/organizations/users/{user_id}/sign_out`), and `read:members` lets the same key look the member up by email address to get their `id`.

A `write:members` key works only in the organization where it was created. If you have linked Claude Enterprise organizations, each one needs its own key, and that organization's primary owner is the person who creates it. Have the keys created before you need them.